The traffic graph for a shipping-container lessor's prompt checker shows a long stretch of timeouts and then a flat line at zero. Employees are still using Claude, and the on-call developer can't see why calls stopped arriving.

In a Claude Enterprise organization using Inference hooks, this pattern matches the circuit breaker. Sustained failures attributable to the AI security server, the HTTPS service that returns allow or deny verdicts, trip the breaker. Anthropic then stops contacting the server and applies the organization's failure handling setting to every request. That setting either blocks requests or allows them to proceed without inspection. If it is set to allow, staff keep working while nothing is checked.

The developer's job is to fix whatever caused the timeouts. The breaker can reset automatically when the server returns verdicts again.